A board-game publisher wants answers to 5,000 player questions, each grounded in the same long rulebook. The developer assumes there is a choice to make between the discount for bulk jobs and the discount for repeated text.

Both can apply. The Message Batches API processes Messages requests asynchronously at 50 percent lower cost, and it supports prompt caching, the feature for content that repeats across requests. Caching can reduce cost and processing time for batch requests, and its pricing discount can stack with the batch discount. The developer puts the rulebook in each request's `system` list as a text block with `"cache_control": {"type": "ephemeral"}`.

One limit applies. Batch requests are processed asynchronously and concurrently, so cache hits come on a best-effort basis, and some of the 5,000 requests may miss the cache.